A student building a study-helper app, Haruto, notices that his request to start an agent with a first question sometimes takes a while to return, and once it came back as a failure. His sessions use no files from S3 at all. He wants to know whether this is expected.

It is. In the beta Claude Managed Agents API for Amazon Bedrock, a session with no S3 resource and no S3 skills folder behaves this way: a Create Session request (`POST /anthropic/v1/sessions`) that includes `initial_events` can wait for the sandbox, and it can fail if the sandbox does not start. Sessions with an `s3_mount` or `s3_object` resource differ, since their create request does not wait and the session is still created. Haruto's code has to allow for a wait and handle a failed create request.